Tom, a tech lead, worries that an AI tool will start editing files before anyone has agreed on what the change should be. He has seen a vague request turn into a large diff that nobody wanted.

Anthropic's "Claude Code, Level 1: From Ticket to Pull Request" workshop addresses this in its "plan, then build" step. Attendees first agree on the change with Claude Code in plan mode. Only after that do they let Claude Code build it and run the tests. Planning before building is one of the habits that Anthropic says make Claude Code work on any codebase. In the free 90-minute session, Tom would go through this sequence on a real ticket for an unfamiliar fintech merchant console.